**Can I start sending the email while it's still streaming?**

*We turned on fine-grained tool streaming for our own `send_email` tool on the Claude API. To save time, I'd like to act on the input as it comes in. How far can I go?*

Only as far as you can undo. Eager input streaming, also called fine-grained tool streaming, lets an application show a user-defined tool's long input while the model is still writing it, and anything shown early should be kept to reversible actions. Filling a draft pane qualifies, because the draft can be cleared or replaced. Sending the message doesn't, because it can't be recalled. The input can also arrive as invalid JSON, so deal with that case before the tool actually runs.